**Does order matter when decommissioning Managed Agents on Kubernetes? We deploy through Argo CD, if that changes anything.**

Order matters: sandboxes go first, charts second. In self-hosted Claude Managed Agents, the dispatcher creates a sandbox for each session, and `helm uninstall` doesn't stop those sandboxes. Remove the charts first and the sandboxes are left in place without network access.

So begin by stopping the dispatcher and deleting the sandbox objects:

```bash
kubectl -n cma scale deployment/cma-dispatcher --replicas=0
kubectl -n cma delete sandboxwarmpools --all
kubectl -n cma delete sandboxclaims --all
```

On GKE, add `kubectl -n cma delete sandboxes --all`. Uninstall the charts once the sandboxes are gone.

Argo CD does add a step. If it or a similar tool manages the deployment, switch off its automated sync permanently before you begin. Copy any session files you need beforehand too, because the uninstall deletes them.